**Say a Claude Tag Bundle holds plugins A, B, C and I send D, C, A, E. What does the list look like afterward?**

Assuming D and E pass the checks for added plugins, you get A, C, D, E. Update Bundle Plugins has no ability to reorder. A and C were already in the Bundle, so they hold their existing relative order even though you sent C first. D and E are new, so they come after the kept plugins in the order you sent them. B disappears because you left it out of `plugin_ids`, and a removed plugin can't always be added back.

That behavior is part of the Claude Tag API, currently in beta and open only to Claude Enterprise organizations.